**I have a 650,000-word archive that fit in a 1M-token window on an older Claude model. Will it fit on Claude Fable 5.2?**

Probably not, going by the approximate figures. The current tokenizer, which was introduced with Claude Opus 4.7, fits roughly 555k words into 1M tokens, or about 2.5M Unicode characters. Models before Claude Opus 4.7 fit about 750k words into the same 1M tokens, which explains why your archive had room there.

Claude Fable 5.2 has a 1M-token context window, so 650,000 words is over the rough 555k-word estimate. Both word counts are approximations. When sizing input for models on the current tokenizer, estimate from 555k words or 2.5M characters per million tokens.